**Bash-style word editing at the Claude Code prompt**

Pressing Ctrl+W at the Claude Code prompt removes text back to the previous whitespace, while Alt+F and Alt+D halt at word end, and punctuation counts as a word separator. These behaviors follow Bash and were adopted on September 4, 2026 in version 2.1.261. One setting lost its function in the same change and now does nothing: `keybindingFlavor`.